**Tools in the Ticketmaster plugin**

The Ticketmaster plugin in the Claude marketplace provides two tools. Under the heading "Tools", its listing on claude.com names them as follows:

- `find_tickets`
- `unified_search`

The page gives the two names without a separate description of each. The plugin as a whole is presented with the tagline "Search Ticketmaster For Events And View Tickets".